Hana maintains a Claude Code plugin of shared database helpers. A reporting team builds its own plugin on top of hers and has declared that it works only with a certain span of her versions. Hana has always released by changing a number and pushing to her main branch, and she wonders whether that is enough now.

She should also tag each release in git. A Claude Code plugin can list another plugin in the `dependencies` array of its `plugin.json` with a semver `version` range, and those ranges resolve against git tags. An author should therefore tag releases whenever other plugins declare a version range on the plugin.

From the plugin directory, Hana runs this in her shell:

```bash
claude plugin tag --push
```

The command creates a `{name}--v{version}` tag, and `--push` sends it to `origin`.